**Which characters a mod's identifiers may use**

Dots, spaces, slashes, and colons fall outside the character set for several identifiers in a Claude Code mod, since only letters, digits, underscores, and hyphens are allowed. Length stops at 64 characters. Six kinds of identifier are held to this: a backdrop's `scene`, a placed row's `id`, and the names of panes, subagent types, tools, and commands.